**First attempt at `axt-verify` in CI and it bails with status 2 straight away. What should I look at?**

Status `2` from Anthropic's verifier for the Access Transparency transparency log (beta) points to usage or configuration. Four things can cause it:

- A flag is missing or malformed.
- `ANTHROPIC_COMPLIANCE_ACCESS_KEY` is not set. The key is read only from that environment variable.
- The API rejects the key with `401` or `403` before any checkpoint (the log's signed statement of its contents) has verified.
- The state file cannot be read or belongs to another origin, the fixed string that identifies one organization's log.

```bash
export ANTHROPIC_COMPLIANCE_ACCESS_KEY="<your Compliance Access Key>"
axt-verify --org 25f6429a-3293-49bf-afed-cb312911554b \
  --state /var/lib/axt-verify/25f6429a-3293-49bf-afed-cb312911554b.state \
  run
```